**Q: I'm pretty new to React Native and just started with the Zoom Meeting SDK. I think any component where I call `useZoom()` has to sit inside some Zoom provider component. Have I got that right?**

You have it right, and the provider's name is `ZoomSDKProvider`. In the Zoom Meeting SDK for React Native, components that call the `useZoom()` hook must be wrapped in `ZoomSDKProvider`. The Zoom plugin for Claude, published in Anthropic's knowledge-work-plugins repository, lists this check in its React Native troubleshooting guide under the heading "Provider/hook misuse". To apply the check, find each component that calls `useZoom()` and confirm that `ZoomSDKProvider` wraps it in your component tree. A component that calls the hook from outside the provider is the misuse that the guide asks you to rule out.